**Does capitalization matter in a Claude Code MCP URL pattern?**

It depends on which part of the URL is capitalized. In the host, case makes no difference, and neither does a trailing dot at the end of a fully qualified domain name, so `https://Mcp.Example.com/*` still matches a server at `https://mcp.example.com/api`. In the path, upper and lower case must agree. These rules belong to `serverUrl` entries, which Claude Code's MCP allowlist and denylist use for HTTP and SSE servers and which accept `*` wildcards, including a `*` in place of the entire scheme.